**A Cowork notification with no Allow button in Claude Desktop**

A Cowork notification about an MCP tool may lack an Allow button, and a scheduled task may continue without making that tool's call. Both behaviors trace to Claude Desktop v3.6556.1, released 2026-10-22. They apply to tools whose MCP server marks them as needing a person. For these tools, the in-app card is the only place where Cowork asks.